**Does a session time limit apply to Claude in Slack?**

An admin may expect that a limit on how long Slack sessions last carries over to work with Claude in channels and DMs. It doesn't. Whatever session-length policy the organization has for Slack, the surface where people address the Claude app does not enforce it. Claude Tag, as that product is named, has no session length enforcement.